An internal IT helpdesk bot has a shared request builder that sets the `fallbacks` parameter on every call to Claude. A teammate then writes a custom retry for refusals and passes it through the same builder, adding the token that the refusal returned.

Those two settings conflict. Under fallback credit, in beta on the Claude Messages API (header `fallback-credit-2026-07-01`), a retry that sends `fallback_credit_token` can't also set `fallbacks`. The hand-written retry should name a permitted fallback model in `model`, carry the token, and leave `fallbacks` out, so the builder needs a way to skip that parameter.

It is also worth asking whether the custom retry is needed. Sending the token yourself, which avoids paying to cache the conversation twice, is for code that writes its own retry. Server-side fallback and client-side fallback both apply the credit for you when no custom logic is required.